A firewall rule that covers `*.svc.ms`, `graph.microsoft.com`, `login.microsoftonline.com`, and a tenant's own SharePoint and OneDrive hosts serves one optional feature of Claude Desktop on third-party (3P): the local Microsoft 365 connector. The rule is required whenever that connector is configured, and the app's exported **Egress** allowlist can leave those hosts out. For GCC High and DoD, take the hosts from the connector's setup steps, which give them separately in the step on network hosts.